# Onboarding memo: your first week running self-hosted Claude Managed Agents

Welcome to the platform team. Here is what to know about web access before agent authors start asking you for it.

**Access.** Self-hosted Claude Managed Agents is not open by default. An organization requests it through its Anthropic account team, and the access belongs to a Claude Console organization. If you are a member of several organizations, sign in to the Claude Console and switch to the one that has it.

**The starting state.** Two built-in tools give agents the web: `web_search` runs searches and `web_fetch` reads pages. A self-hosted server ships with both switched off, so no agent can use them until an operator enables them. When they are on, they work through our inference provider, the service that runs the model. Text from a session can then leave inside a search query or a URL, reaching the provider's search service and the sites that the agent reads.

**Requests that suit these tools.** Expect authors who want an agent to research a topic or to read current documentation. Others will bring an agent over from the hosted service and want it to keep the web access it had there. The tools serve all of these cases, unless the queries and URLs have to stay under our control.

**Before you say yes.** Confirm that the inference provider supports the web tools that the agent needs. Where model traffic passes through a model gateway, also get its owner to confirm that both tool definitions are forwarded unchanged to a provider that runs them.